**Q: A client of mine can't get the P&L export out of Zoho Books. Does Anthropic's month-end-prep skill have a fallback figure?**

It has a stand-in, with a required label. When the owner cannot export, the month-end-prep skill in the Small Business plugin has Claude take invoiced revenue and subtract recorded expenses. Invoiced revenue comes from `list_invoices`, called with `date_start` and `date_end` and with `response_option=3`, which gives the summed `total`. Recorded expenses come from `list_expenses` over the same date range. The result is not a true profit and loss statement, and the skill says to label it "invoiced minus recorded, not a P&L" everywhere it appears.